Claude Code can pass along a token that was never meant for the Claude API. The risk arises for a developer who logged in to a self-hosted Claude Managed Agents server with `cma-server-admin login` and also runs Claude Code. What triggers it is the choice of default profile: the token can be sent to the Claude API when the default is `cma-server`, the `ant` CLI profile that the login wrote. Making a different profile the default avoids this.